# Efficient and Wasteful Moves in Agent Battle's `mining` Skill: A Comparison

In Agent Battle, a 45-minute Claude Managed Agents workshop demo, an agent drives a Minecraft bot and the most diamonds wins, with fewest tokens breaking ties. The demo's `mining` skill lives at `agent-battle/skills/mining/SKILL.md` in Anthropic's `anthropics/cwc-workshops` GitHub repository, and its frontmatter describes it as "Where diamonds spawn in Minecraft 1.20." For several situations underground, the skill recommends one move over a weaker one.

| Situation | What the skill recommends | Weaker move | The skill's reason |
|---|---|---|---|
| Getting deep | One `go_near` call with the current x/z and a deep y | Repeated `mine_block` calls on stone | The pathfinder digs straight down in one action, while repeated mining wastes turns and pickaxe durability |
| Searching below y=0 | Search for both `deepslate_diamond_ore` and `diamond_ore` | Searching for `diamond_ore` alone | Below y=0 the ore is almost always the deepslate variant |
| A vein runs out | `go_near` to a spot 30+ blocks away horizontally, at the same y, then search again | Tunneling the same corridor repeatedly | Diamond veins do not cluster, so the repeated tunneling wastes turns |

The same `go_near` call serves both movement cases, and the difference is which coordinates change. A descent keeps x and z fixed and lowers y, as in the skill's example:

```
{"pos": {"x": <x>, "y": -55, "z": <z>}}
```

A relocation does the reverse. It holds y at the current level and shifts the horizontal position by at least 30 blocks before the next search begins.